**Scope of the `otlp_*` keys**

The `otlp_*` keys (`otlp_endpoint`, `otlp_headers` and `otlp_resource_attributes`) configure OpenTelemetry export for the Claude Office add-in. Setting them in the manifest applies one collector org-wide. Per-user telemetry routing belongs in the bootstrap endpoint, the customer-hosted HTTPS endpoint that returns JSON for each user at startup. Extension attributes are not an option here, because Anthropic's Entra app doesn't carry the `otlp_*` keys as extension attributes.